Family trees take a long time to trace, so a genealogy service lets its `claude-opus-5-5` agent search parish records for many steps. When the transcript grows, the service's own Python code replaces the early messages with a synopsis. Jobs that pass this point run on as if the allowance were brand new.

The agent uses task budgets, a beta feature (header `task-budgets-2026-03-13`) that shows Claude a countdown of the tokens left in an agentic loop. The server keeps no record of what was spent before a client-side rewrite, so with `remaining` omitted the countdown resets to `total`. Supplying the field makes it continue from where it stood:

```python
output_config = {
    "task_budget": {
        "type": "tokens",
        "total": 128000,
        "remaining": 128000 - tokens_spent_so_far,  # usage of messages removed so far
    },
}
```

This reset concerns history that the client rewrites. Server-side compaction during a turn does not reset the budget: tokens the turn consumed earlier still count.